**Q: I believed effort defaults to `high` on the Sonnet 5 line. After swapping `claude-sonnet-5` for `claude-sonnet-5-6`, is that still true?**

That was the default on Claude Sonnet 5, but Claude Sonnet 5.6 defaults to `medium`. Effort is the request parameter that controls how much the model thinks, so set it explicitly if you relied on `high`.

Three larger differences affect Messages API code coming from Claude Sonnet 5. Thinking can't be disabled on Claude Sonnet 5.6. Forced tool use, meaning a tool choice of `any` or `tool`, returns an error, so use `auto` or `none`. Edits to earlier turns of the conversation return errors as well. Input and output prices are the same as on Claude Sonnet 5.